To request five essay prompts on Contracts in the law-student plugin of Anthropic's claude-for-legal repository, a student supplies a subject, a count and a method flag:

```
/law-student:session Contracts 5 --essay
```

The flag can be left off, as in `Evidence 10`, and the available choices are `--mbe`, `--essay` and `--flashcards`. If the student omits the subject or the count, Claude is instructed to ask, "What subject, and how many questions?" This argument handling belongs to the plugin's `session` skill.